Finding the contractors who may need a 1099 in QuickBooks starts with two filters: a vendor type of "1099 eligible", where the user has tagged vendors, or a category of consulting, contract labor, subcontractor, freelance, design, legal, accounting, marketing or staffing. These are applied to every check and bill payment between January 1 and December 31. Each match yields a name (preferably the legal one), an EIN/SSN that signals a W-9 on file, the yearly total, individual dates and amounts, and the type or eligibility flag. This is year-end mode of tax-season-organizer, a skill in Anthropic's small-business plugin.